**Claude Haiku 5.5 shows two price rows. Which one is mine?**

The size of your prompt decides. Claude Haiku 5.5 is priced by prompt length: a request with a prompt of up to 100,000 tokens pays the lower prices, and one whose prompt is over 100,000 tokens pays the higher ones. With the Batch API, which processes requests asynchronously, that means $0.05 input and $0.25 output per million tokens at or below the line, and $0.25 input and $1.25 output above it.

Measure the prompt by adding up every input token in the request. Tokens read from the prompt cache and tokens written to it both count. A request with 70,000 cache-read tokens, 20,000 cache-write tokens and 15,000 other input tokens totals 105,000, which puts it in the higher tier.